**Extended thinking: platform status**

Platform availability for extended thinking, Claude's deprecated fixed-budget thinking setting (`budget_tokens`) for earlier models, is marked stable on each of these:

- Claude API
- Amazon Bedrock
- Amazon Bedrock (bedrock-runtime)
- Claude Platform on AWS
- Claude Models on Google Cloud (Anthropic managed)
- Claude Models on Google Cloud (Google managed)
- Microsoft Foundry

The chosen model must also be one that supports extended thinking.